One check comes before depending on zero data retention for an agent whose notes outlive a conversation: find out whether the Claude model in the request is among the Covered Models. The reason is the qualifier on the status, which reads "Eligible (restrictions apply to Covered Models)". This qualifier belongs to the memory tool, Claude's client-side file store for information kept between sessions, when it is used as `memory` on `/v1/messages`.